The `retry_status` field on `session.error` events is where retries show up on a self-hosted Claude Managed Agents server. It is named `retryStatus` in the Java and PHP SDKs and `RetryStatus` in the C# and Go SDKs. A type of `retrying` marks a retry. The session's status offers no such signal: it stays `running` throughout, and `rescheduling` never appears, so a filter on that status returns nothing.